**Q: Zoom Meeting SDK, React Native: same options on iOS and Android?**

Not all of them. The Zoom plugin's architecture notes for the React Native Meeting SDK, found in the anthropics/knowledge-work-plugins repository, say that some options are platform-specific and name two: `logSize` belongs to Android, and `bundleResPath` belongs to iOS. This follows from how the package is built. `@zoom/meetingsdk-react-native` is a wrapper around two separate native Meeting SDKs, ZoomSDK on Android and MobileRTC on iOS, so a single JavaScript package can carry settings that concern only one of them. If you share configuration across both builds, keep in mind that `bundleResPath` is the iOS one and `logSize` is the Android one.